A new contractor at a shipping company signs in with `az login` and plans to use Claude Code without storing a key. Azure administrator Gareth has to decide which permission to grant her account.

When Claude Code authenticates to Microsoft Foundry with Microsoft Entra ID, or with a bearer token that Entra ID issued, the identity needs a role under Azure role-based access control (RBAC). Gareth assigns either `Foundry User` or `Cognitive Services User` to the contractor's identity on the Foundry resource.

If he cannot spot `Foundry User` in the list, he should look for `Azure AI User`, the previous name under which the role may still appear. Should neither role meet the company's needs, custom roles are an option, and the Microsoft Foundry RBAC documentation at https://learn.microsoft.com/en-us/azure/foundry/concepts/rbac-foundry covers them.